**Does `amount` in Claude's cost analytics already have our credits subtracted? And why is it a string?**

Credits aren't subtracted. On `GET /v1/organizations/analytics/cost`, part of the beta Usage and Cost Analytics API, `amount` is the cost after discounts and before credits. Its companion `list_amount` is the list price, so the gap between the two reflects your discounts.

Both fields are decimal strings, and the unit is cents, so parse them and divide by 100 to get dollars. In Python:

```python
from decimal import Decimal

amount = "1250.5"                 # cents, as returned
dollars = Decimal(amount) / 100   # 12.505 USD
```

Reading that value as dollars would overstate the cost a hundredfold.